**Does Claude's Zoom plugin come with a list of the Zoom Phone endpoints somewhere, or do I have to dig them up myself?**

It comes with one. The Zoom plugin, a partner-built Claude plugin in the anthropics/knowledge-work-plugins GitHub repository, has a Zoom Phone API reference file inside its rest-api skill, at `skills/rest-api/references/phone.md` under `partner-built/zoom-plugin/`. The file describes itself as the "Authoritative endpoint inventory for Phone" and says that it mirrors the official Zoom API Hub OpenAPI document for that product area. It groups endpoints by tag, and each row of its tables gives the HTTP method, the path, a short summary and the operation ID.